A session's `status` field takes a different type during an agent pause on a self-hosted Claude Managed Agents server. For every session of that agent that hasn't ended, the response holds an object like the agent's own `status` where a string would normally be. C# and Go spell the field `Status`. Reading it can raise an error in five SDKs: C#, Java, PHP, Ruby and Rust. Any code that treats the value as a string can break until the pause is lifted.